A newsroom tool drafts headlines through the `ant` CLI on Amazon Bedrock. When the developer points it at `global.anthropic.claude-opus-4-6-v1`, the ID for Claude Opus 4.6, he gets a 400 error.

The API version is the thing to check. By default, `ant` sends API version `2026-10-21`. Claude models numbered 4.6 or lower, including Claude Opus 4.6, don't support that version on Bedrock, and requests to them that carry it can return a 400 error.

To call those models, he passes `ant` a request body on stdin (standard input) and sets `anthropic_version` to `bedrock-2023-05-31` inside it. The body needs this field:

```json
{"anthropic_version": "bedrock-2023-05-31"}
```

The same adjustment applies to the other models numbered 4.6 or lower on Bedrock's `bedrock-runtime` endpoint, such as Claude Sonnet 4.6 and Claude Haiku 4.5.